`{ type: "mcp_toolset", mcp_server_name: "my-tools" }` contains no URL. In Claude Managed Agents (beta), this kind of `tools` entry identifies its MCP (Model Context Protocol) server by name: the `mcp_server_name` value repeats the `name` from the agent's `mcp_servers` array, and the address is written only there. The relevant parts of a TypeScript `client.beta.agents.create` call:

```typescript
mcp_servers: [
  { type: "url", name: "my-tools", url: "https://my-mcp-server.example.com/sse" },
],
tools: [
  { type: "mcp_toolset", mcp_server_name: "my-tools" },
],
```